**My champion wants something to forward to their CFO. I've got all the account facts in Claude. How do I ask for a page that's safe to send?**

Ask Claude for a customer one-pager and name the reader, such as a CFO who hasn't attended your meetings. Spell out the content: the outcome in the headline, results with their numbers, the plan with dates and owners, the next step, and your contact details. Name the sources, for instance a pilot report in your project and your latest email thread, and have Claude credit them at the foot of the page. State the exclusions explicitly: pipeline coverage, deal size, forecast category, discount limits, price, and other customers' names. Also ask Claude to tell you what to confirm before you send it.